`litigation-legal`, the Litigation Counsel Plugin in Anthropic's claude-for-legal repository, uses two file formats for tracking matters. Its portfolio log, `_log.yaml`, is YAML because rollup skills, which summarize across the log, can parse it. The per-matter files are markdown because that is where counsel reads and edits. Both are checked into the folder as plain text, with nothing proprietary.